Requests such as "add this to the handbook", "handbook change" or "update the handbook" point to one particular skill in the Employment Legal plugin for Claude. That skill compares the proposed edit with the current handbook version and calls out two kinds of consequences: ripple effects and impacts on state supplements. In the plugin's marketplace listing it appears as `handbook-updates`.